**A 400 from the queue check, and how to tell which kind**

Overnight, the health script that Owen wrote for his accounting startup began failing. It asks the Claude API about an environment's job backlog, and all it logs is "400". He needs more than the status line to branch on.

The beta Get Queue Statistics endpoint, `GET /v1/environments/{environment_id}/work/stats`, has two specific error codes, and both come with HTTP status 400:

- `claude_code_key_creator_not_member`
- `organization_on_hold`

Because the status is identical, the way to separate them is the response body, where the code appears as the value of `error.details.error_code`. Owen should log that value and match it against the two strings. His handler also needs a fallback branch, since this endpoint, like any Claude API method, can return the general HTTP errors as well.